**Q: I'm pretty new to scanpy. I transferred cell type labels from an atlas to my own cells with scANVI, and now I'd love to look at both datasets in one place. How do I get them into a single object without losing track of which cell came from where?**

Tag each dataset first, then merge them. The scvi-tools skill's label transfer reference, in the bio-research plugin of Anthropic's knowledge-work-plugins repository, adds an `obs["dataset"]` column set to "reference" or "query". It stores each model's latent representation, the scANVI embedding of the cells, in `obsm["X_scANVI"]`, and joins the two AnnData objects with `sc.concat`:

```python
adata_ref.obs["dataset"] = "reference"
adata_query.obs["dataset"] = "query"

adata_ref.obsm["X_scANVI"] = scanvi_ref.get_latent_representation()
adata_query.obsm["X_scANVI"] = scanvi_query.get_latent_representation()

adata_combined = sc.concat([adata_ref, adata_query])
```